A cleanup job that deletes a session right after the agent updates a memory store risks dropping that update, if the sandbox hasn't saved it yet. In self-hosted Claude Managed Agents, the sandbox needs time to save memory store changes before the session is deleted. The step that provides this time is archiving the session ahead of the deletion.